About 95% accuracy on data analytics questions is the figure Anthropic's data team reported for Claude in work that preceded its August 2026 article on the Slack analytics agent. By the team's account, three primary artifacts produced the result. One was a governed semantic layer, another was a set of skill files encoding its analytical conventions, and the third was an evaluation suite for measuring performance. The post describing this work centered on Claude Code, where Anthropic's data scientists and data engineers primarily develop.